A Slack channel where nothing has happened lately still gets a mention in a multi-channel digest. The instruction Claude follows reads: "If a channel has no recent activity, note that it's been quiet and mention when the last message was posted (if visible)." The time of the last post is therefore reported only when Claude can see it. This is step 5 of the `channel-digest` command in the partner-built Slack plugin, part of anthropics/knowledge-work-plugins on GitHub.